A parent role in Claude centralized management, meaning parent organization owner or parent organization admin, applies at the company level only. It doesn't add the person to a child organization (an individual Claude organization under the parent) or let them sign in to one. A parent owner or admin who needs to work in a child organization has to be added like any other user. They can, however, audit configuration and view compliance data across child organizations through the API. Centralized management is in beta on Enterprise plans.